**Q: I keep seeing port 8410 mentioned for self-hosted Claude Managed Agents. What's it for, and is it open out of the box?**

Port 8410 belongs to the server's listener for the egress gateway. The egress gateway is an optional proxy that sits between your sandboxes and the internet, and the server listens for it on a port separate from API requests.

This listener is off by default and opens only if you turn it on. Once on, its default address is port 8410 on every interface, unlike the API listener, which defaults to `127.0.0.1:8400` and is reachable only from the same machine. The credential that the egress gateway listener asks for is the gateway's key.